The owner of a homebrewing recipe assistant on Claude Opus 5.5 counts failed requests in a spreadsheet and arrives at an alarming total. Many rows come from the same few chats.

Those rows come from the preserved-thinking check, under which an edit to an earlier turn invalidates every later `thinking` block. The same stale block fails again on each request that replays it, so a per-request count overstates the damage.

`shared/preserved-thinking-migration/drop_block_probe.py`, part of the `/claude-api preserved-thinking-migration` workflow, gives the useful measurement. It replays a captured conversation with the controls turned on and records what the API dropped and why, both per turn and per conversation. The per-conversation figure shows whether a fix worked.

The probe is dependency-free Python 3. Only its live modes need credentials, and it never prints them. Prefix its path with the skill's base directory and run it from the project directory.